**Channel scope as the only place for a host's credentials (Claude Tag)**

Channel scope is the narrowest of Claude Tag's three scopes, below the workspace and **Slack** (every connected workspace and channel). Attaching credentials for a host only at the channel's own scope keeps that channel on one credential for the host. A channel credential takes precedence just for the requests it covers, and it can be limited to certain paths or HTTP methods. When a wider scope also carries a credential for the host, Claude uses that one for requests the channel's credential doesn't cover.